Status 403 is one of the ways an attempt to add a user to a Workspace can fail in the Claude API. For the beta Create Workspace Member endpoint, one endpoint-specific error code is tied to HTTP 403, and reading `error.details.error_code` in the response body shows whether it is the one that was returned. That code is `sandbox_egress_restricted`.